`archived.archivedAt().orElseThrow()` extracts the archiving time of a Claude Managed Agents agent in the Java SDK. Here `archived` is the object returned by the beta method `client.beta().agents().archive(...)`. The `archivedAt()` accessor yields an optional, not the value itself, so an unwrapping step is needed, and `orElseThrow()` is one way to perform it.

```java
var archived = client.beta().agents().archive(agent.id());
System.out.println("Archived at: " + archived.archivedAt().orElseThrow());
```